**What format do I use to list org design systems, and which one is the default?**

*Admin here, Claude Desktop on 3P. Is the plugin name enough?*

You need two names. Write each entry as `plugin@marketplace`, and take both parts from `marketplace.json`: the plugin's `name` goes before the `@`, and the marketplace's `name` goes after it. A plugin called `acme-design-system` in a marketplace called `acme-brands` becomes:

```text
acme-design-system@acme-brands
```

Order decides the default. Whichever design system comes first in the list is your organization's default, so listing `acme-design-system@acme-brands` ahead of `acme-events@acme-brands` makes the former the default. The list goes in the **Design systems** row in the Enterprise Admin Console, or in `artifactsDesignSystemPlugins` in MDM or on a bootstrap server.